Reading `$entry->customID` tells PHP code which request a Claude message batch result belongs to. A message batch is a set of Claude API requests sent together, and its results may arrive in any order, so position in the stream says nothing reliable about origin. With the Claude PHP SDK, a lookup table keyed by the ID restores the link.

```php
$titles = ['req-1' => 'Chapter one', 'req-2' => 'Chapter two'];

foreach ($client->messages->batches->resultsStream($batch->id) as $entry) {
    echo $titles[$entry->customID], ': ', $entry->result->type, "\n";
}
```